**The `/doctor` usage check**

The usage check is a part of Claude Code's `/doctor` setup checkup on Pro, Max, Ultra, Team and Enterprise plans. It covers the changes that `/usage` recommends to lower your plan usage, measured over the last 7 days. Claude proposes the changes it can make itself and reports the rest as advice, such as a command for you to run. The check requires Claude Code v2.1.305 or later, and `/doctor` leaves it out while Remote Control is connected.